**Q: Claude Managed Agents: how do I avoid losing session events when the stream drops?**

Use the consolidation pattern, which overlaps the live SSE stream with a history fetch. A session's stream never replays past events, so the history has to fill the hole. Run these steps on every connection, including the first one:

1. Open the SSE stream (`GET /v1/sessions/{id}/events/stream`) before anything else.
2. Fetch the event history (`GET /v1/sessions/{id}/events`) to cover any gap.
3. Hand your application the history events first and the stream events second.
4. Deduplicate by event ID, since the overlap means one event can appear in both places.

The order of the first two steps matters, because the stream delivers only events that occur after it has been opened.